**Editing shared artifacts and seeing who can open them in Claude Code**

A user with edit access to someone else's shared artifact can have Claude change that artifact directly. Claude Code 2.1.275, dated September 17, 2026, guided Claude to do so and not to publish another copy. After publishing or reading a page, the result stated who could open it and which options the owner's Share menu offered. First-time publishing called for a single word as the tab icon, where an emoji favicon had been requested before. All three changes belonged to the Artifact tool.